People who want an email and calendar assistant for Gmail or Outlook that works from Claude can find one in the Claude marketplace. The tagline on its page reads "The best email & calendar assistant for Gmail & Outlook," a claim made by the listing itself. The plugin carrying that tagline is Superhuman Mail, and its address is claude.com/marketplace/plugins/superhuman-mail.